**Which Miro Plugin Skill Fits the Task? A Decision Guide**

The Miro plugin for Claude Code lets you direct Claude to any Miro board by its URL. Claude can then read how the board is structured and what it contains, summarize it, build polished deliverables from it, or generate working code from your designs. The plugin divides tasks among custom skills. The questions below match five common needs to the skill that covers each.

**Do you need to know what a board holds?** Choose /miro-browse. It explores a board and summarizes what is there.

**Do you need a diagram, new or revised?** Choose /miro-diagram. Creating diagrams and updating them both fall to this skill.

**Do you need a written document on the board?** Choose /miro-doc, which writes documents on the Miro canvas.

**Do you need information in a table?** Choose /miro-table, the skill that builds structured tables.

**Do you need the board's content in files for development work?** Choose /miro-code-spec. Intended for development workflows, it pulls board content into local spec files for planning and implementation.

One way to sort these five is by what each leaves you with: a summary from /miro-browse, a diagram from /miro-diagram, a document from /miro-doc, a table from /miro-table, and local spec files from /miro-code-spec.